**How long an MCP resource stays fresh, and who may share a cached copy**

After reading a resource with `resources/read`, a client that caches the reply faces two questions. The first is how long the result can be treated as fresh, and Model Context Protocol (MCP) version 2026-07-28 answers it with a number of milliseconds, such as `60000`, in the hint `ttlMs`. The second is whether a cache may serve the result across authorization contexts. Sharing of that kind is forbidden when the other hint, `cacheScope`, has the value `"private"`.

```json
{ "ttlMs": 60000, "cacheScope": "private" }
```